An online furniture retailer already has a nightly job that exports its Anthropic audit activity page by page. Asked to add records of Anthropic staff viewing content, the developer starts sketching a second exporter with its own paging and date logic.

A second exporter is unnecessary. Access Transparency events, which record human views of covered content, are `anthropic_access` activities on the Compliance API Activity Feed. They share pagination, date-range filtering, and the response envelope (`has_more`, `first_id`, `last_id`) with the rest of that feed. Date ranges use `created_at.gte` and `created_at.lt`. This curl request covers one day:

```bash
curl --fail-with-body -sS -G \
  "https://api.anthropic.com/v1/compliance/activities" \
  --data-urlencode "activity_types[]=anthropic_access" \
  --data-urlencode "created_at.gte=2026-06-08T00:00:00Z" \
  --data-urlencode "created_at.lt=2026-06-09T00:00:00Z" \
  -H "x-api-key: $ANTHROPIC_COMPLIANCE_ACCESS_KEY" \
  -H "anthropic-version: 2026-10-21"
```

The retailer's existing paging code handles the response in the same way it handles other Activity Feed queries.